Upgrading from Claude Opus 4.5 to Claude Opus 4.6 on Amazon Bedrock's `bedrock-runtime` endpoint leaves one risk in place: either version might answer the `thinking-display-titles-2026-12-01` beta header with a 400 error. That warning is absent for Claude Opus 4.7, 4.8, 5, 5.5 and 5.6 on the same endpoint. All seven versions are nonetheless listed in beta for the Messages API feature behind the header, thinking titles, which streams short lines about Claude's work while it thinks.